The AI Fluency Index, Anthropic's study of AI collaboration behaviors in Claude.ai conversations from January 20–26, 2026, found slightly lower rates on Saturday for some behaviors. Iteration and refinement, for example, was 81.4% on Saturday compared with a weekday peak of 87.9%. Anthropic read this as suggesting modest differences between casual and purposeful use, while noting that no day showed meaningful structural deviation.